**Three lifetimes: the session, the viewer server and the viewer URL**

Watching a Claude Managed Agents session through the `ant` CLI involves several things that start and stop independently. Much confusion comes from assuming that they share a clock.

*The session* lasts longest. `ant beta:sessions connect <session-id>` does not create it. The command joins a session that is already there, such as `sesn_011CZkZAtmR3yMPDzynEDxu7`, replays its transcript, tracks new activity and lets you step in. Closing the terminal view with Ctrl+C, or with Ctrl+D when nothing is typed, only detaches you. The agent's work continues, and a later `connect` brings back the complete history. A session that is `terminated` or archived can still be opened, though only for reading.

*The local server* exists when you add `--web`, which serves the Console's session viewer from your own machine. It stays up until Ctrl+C is pressed in the terminal that runs it.

*The URL* is the briefest of the three. The command prints it and, unless `--no-browser` is given, opens it in the browser. It admits one opening, and that opening has to happen within two minutes. After that, the tab that used it can be reloaded, but a second tab or browser needs a new run of the command.

```sh
ant beta:sessions connect sesn_011CZkZAtmR3yMPDzynEDxu7 --web --no-browser
```

With this form, the two-minute window is yours to meet by pasting the address into a browser. If you miss it, you have lost only the link. Run the command again for a new one.